# Troubleshooting: a scheduled deployment produced no session

**Applies to:** Claude Managed Agents scheduled deployments (beta, header `managed-agents-2026-04-01`), Python SDK.

**Symptom.** The cron time passed, yet no new agent session exists.

**Where to look.** Check the deployment runs. A deployment run is the record generated for each trigger attempt, and it tracks success or failure separately from the session lifecycle. Triggers can fail for several reasons, including an archived environment or rate-limited session creation.

**Step 1.** List only the failures by passing `has_error=True`:

```python
for run in client.beta.deployment_runs.list(
    deployment_id=deployment.id,
    has_error=True,
):
    print(run.created_at, run.error.type, run.error.message)
```

**Step 2.** Read the record. A failed run looks like this:

```json
{
  "type": "deployment_run",
  "id": "drun_01abc124",
  "deployment_id": "depl_01xyz",
  "trigger_context": { "type": "schedule", "scheduled_at": "2026-05-09T00:00:00Z" },
  "session_id": null,
  "error": {
    "type": "environment_archived_error",
    "message": "environment `env_01abc` is archived"
  },
  "agent": { "type": "agent", "id": "agent_01ghi789", "version": 3 },
  "created_at": "2026-05-09T00:00:01Z"
}
```

The `session_id` is `null` because session creation was rejected. The `trigger_context` shows which scheduled time the attempt belongs to, and `agent` gives the agent's type, ID and version.

**Step 3.** Use `error.type` to find the reason for the rejection. Example values are `environment_archived_error`, `agent_archived_error` and `session_rate_limited_error`. The accompanying `message` adds detail, and in the record above it names the archived environment.

To compare failures with successes, drop the `has_error` filter and print `run.session_id or run.error.type` for each run.